**How much does each task cost now?**

For an agent built on the Claude API, a telling number after any optimization is what one task costs once the change is in. Anthropic publishes an example that reports exactly this figure: as levers are applied to a working agent, a cost-per-task result follows every step. That example is Anthropic's cost optimization cookbook for the Claude API, found at platform.claude.com/cookbook/cost-optimization-cost-optimization.